**No `fallback` block means Fable answered, correct?**

*My logic for Claude Fable 5.2 with the beta `fallbacks` parameter: zero `fallback` blocks in `content`, so the primary model served the turn.*

That inference breaks. A `fallback` content block in a Claude API response records one model that ran and declined during this turn: `from.model` is the decliner and `to.model` is the model that continued. Sticky turns carry no such block, even though a fallback model serves them. Use the blocks to list handoffs:

```bash
echo "$response" | jq -r '.content[] | select(.type == "fallback") | "\(.from.model) declined; \(.to.model) continued"'
```

To detect who served the turn, look for `fallback_message` entries in `usage.iterations`, and confirm that `stop_reason` isn't `"refusal"`.